# How to check a GitHub plugin marketplace with the Plugins API

These steps use Validate Plugin Marketplace Repository to see whether a marketplace in a public GitHub repository would synchronize into claude.ai. The Plugins API is for Claude Enterprise organizations only, excluding those with HIPAA readiness enabled.

1. **Get a key.** Use an Admin API key that holds the `read:plugins` or `write:plugins` scope. Neither `read:org_audit` nor `read:compliance_org_data` gives access.
2. **Choose headers.** You may send `anthropic-beta: ce-plugins-2026-09-01`, but it is optional. If you leave it out, `anthropic-version` becomes mandatory.
3. **Set `repository_url`.** This required field takes an `https://` URL on github.com that names exactly `owner/repo`; a trailing `.git` or `/` is fine. The request fails with a 400 if the URL exceeds 2,048 characters, uses another host or scheme, has a port other than 443 or 80, or embeds credentials.
4. **Optionally set `ref`.** A branch name validates the tip of that branch, and a full 40-character SHA validates that commit. Without `ref`, the endpoint reads the branch that a synchronization would read, usually the default branch. If it reads a different one, the `ref` in the report names it.
5. **Send the request.**

```bash
curl https://api.anthropic.com/v1/organizations/plugin_marketplaces/validate_repository \
    -H 'Content-Type: application/json' \
    -H 'anthropic-version: 2026-10-21' \
    -H "Authorization: Bearer $ANTHROPIC_API_KEY" \
    -d '{
          "repository_url": "https://github.com/example-org/example-marketplace",
          "ref": "main"
        }'
```

This call omits the beta header, sends `anthropic-version: 2026-10-21` as it then must, and validates the tip of `main`.